An engineer building a tutoring app for Android phones is unsure when to check that the app may use the camera and microphone: at launch, or later, once the meeting code is running. In the Zoom Meeting SDK Android lifecycle described by the partner-built Zoom plugin, part of Anthropic's knowledge-work-plugins repository, that check belongs to the very first step. Step one is app boot plus a permissions precheck covering camera, microphone and notifications, as needed. Initializing the SDK is step two, done through an `InitSDK`-style flow in the Android layer. The same guide lists permissions among the causes of device/media state mismatches, one of its failure domains. For the tutoring app, the order is to boot, precheck the permissions that it needs, and then initialize the SDK.